**`egress-check.sh`**

`egress-check.sh` is the egress check script for self-hosted Claude Code runners that send traffic through the self-hosted Agent Proxy, which is in public beta. It tests two things: that the proxy answers, and that other paths, such as DNS, outside hosts, and cloud metadata, are blocked by the egress rule, the network rule that limits what runners reach. Run it on a throwaway runner, meaning a temporary container or VM started from the runner image under that rule. Use your own shell there, as the runner's user, and stay outside any session.